Server load, downtime and a custom authorization setup all affect schedules in self-hosted Claude Managed Agents without leaving an error to read. If your servers were busy or down, expect runs to be late or skipped. If you use your own authorization service, that server doesn't run schedules at all. These are the two explanations to test when a scheduled deployment stops starting sessions and its runs contain no error.